`IZoomVideoSDKAudioSettingHelper`, `IZoomVideoSDKVideoSettingHelper` and `IZoomVideoSDKShareSettingHelper` are settings helpers in the Zoom Video SDK for Windows, handling audio settings, video settings and share settings in that order. The Windows API reference of the partner-built Zoom plugin, in the anthropics/knowledge-work-plugins repository, places a fourth class in the same "Settings Helpers" group: `IZoomVideoSDKTestAudioDeviceHelper`, which is for audio device testing.